**Which admin chores does Zocks take off an advisor's plate?**

Four tasks are named in the Claude Marketplace listing for Zocks, an AI assistant for financial advisors: it preps the advisor, takes detailed notes, updates the firm's systems, and drafts the follow-up. Zocks claims the effect reaches beyond the people who try new tools first, saying, "The admin disappears across the whole firm, not just for early adopters." The company presents this as making every advisor as productive as the firm's best. Both productivity statements are Zocks's own claims about its product.